**Q: How many model names do I change when an app with the advisor tool moves to Claude Fable 5.2?**

You change two. Besides the executor (the main model), update the `model` in the beta advisor tool's definition to `claude-fable-5-2` or `claude-mythos-5-2`, the only advisors a Claude Fable 5.2 executor accepts. A Claude Managed Agents agent with an advisor needs the same update to its advisor's `model`.

Timing matters for the tool definition, because that change edits `tools`. Apply it in new conversations. In an ongoing one, sending earlier thinking blocks back after the change fails the prefix check, which detects mid-conversation edits, and returns a 400 error. The exception is when `prefix_mismatch_behavior` is `"drop_block"`, a stopgap that needs the `thinking-binding-controls-2026-08-01` beta header.